`package_skill.py`, from the skill-creator skill in Anthropic's anthropics/financial-services GitHub repository, will not package a Claude skill that fails its automatic validation. In that case the script reports the errors and exits without creating a .skill file, the distributable package it would otherwise produce. The author must fix the validation errors and then run the packaging command again:

```bash
scripts/package_skill.py <path/to/skill-folder>
```